**Checklist: moving a Go program to Claude API version `2026-10-21`**

An API version applies to every request sent to the Claude API. In the Anthropic Go SDK it is tied to the SDK's major version: requests use the API version that was current at the release of that major version. Adopting a new API version is therefore a major-version upgrade of the dependency.

1. **Confirm the target.** API version `2026-10-21` first appears in SDK version 2.0.0, so the goal is major version 2.
2. **Check the toolchain.** The library requires Go 1.25+.
3. **Fetch the module** at its version 2 path:

   ```bash
   go get github.com/anthropics/anthropic-sdk-go/v2
   ```

4. **Update the imports**, including subpackages such as `github.com/anthropics/anthropic-sdk-go/v2/option`.
5. **Send one request and inspect the raw JSON.** This sample assumes a `client` made by `anthropic.NewClient()`:

   ```go
   message, err := client.Messages.New(context.TODO(), anthropic.MessageNewParams{
   	MaxTokens: 1024,
   	Messages: []anthropic.MessageParam{
   		anthropic.NewUserMessage(anthropic.NewTextBlock("Name three prime numbers.")),
   	},
   	Model: anthropic.ModelClaudeOpus5_6,
   })
   if err != nil {
   	panic(err)
   }
   fmt.Println(message.RawJSON())
   fmt.Println(message.JSON.ID.Raw())
   ```

The first print statement shows the complete response as a JSON string. The second narrows the view to the ID alone: a property defined on the struct has an entry under `JSON`, and `Raw()` on that entry returns the raw JSON of only that property.